**A command copied from a Windows file gets rejected, and I never see an approval request**

*The text looks ordinary to me. Self-hosted Claude Managed Agents, `bash` tool, permission policy set to `always_ask`.*

The command probably holds characters you can't see. Under `always_ask`, your server denies a `bash` call outright, without prompting, when the command contains invisible or control characters, because some of them can hide text.

Windows line endings are a likely cause in your case. Non-breaking spaces that came in with pasted text are another. To fix it, have the agent write any invisible or control characters in the command as escape sequences.